**Q: Building computer use with Claude in Python. Do I have to hand-write the parsing for every click and keystroke?**

You don't have to start from scratch. The Python SDK for the Claude API has a computer toolset class, and so does the TypeScript SDK. In those two languages it is the recommended place to begin. The class parses each action Claude requests and builds the result that goes back to Claude.

The class is in beta. That status belongs to the SDK class: the underlying API tool, `computer_toolset_20260801`, is generally available and needs no beta header. You still provide the sandboxed desktop environment yourself, since computer use is a client-side tool. The class is documented at `https://platform.claude.com/docs/en/agents-and-tools/tool-use/browser-use-sdk.md`.